**Paying for a security tool from spending already committed**

A finance director at a software consultancy gets a request from the security team for a new vulnerability platform. The company already has a commitment with Anthropic, and he wonders whether the purchase needs separate money.

If the platform is Checkmarx, the existing commitment can count. Checkmarx, an application security platform for finding, prioritizing, and fixing vulnerabilities before code ships, is available through the Claude Marketplace. Customers who have an existing Anthropic commitment can apply it to buying Checkmarx there.

The condition matters: applying a commitment is an option for organizations that already hold one with Anthropic. As a next step, the Checkmarx marketplace listing invites buyers to get in touch: "Contact our team to find the right path for your organization." The director can raise his company's commitment in that conversation.